**Q: What does Claude Code do with a bad value in the Enterprise Admin Console's JSON? Fail open or fail closed?**

It depends on the kind of setting. When a switch or a group in the JSON on the **Claude Code** page has a value that Claude Code can't read, it applies the strictest value for most of them. Take this entry:

```json
{ "permissions": { "disableBypassPermissionsMode": "allow" } }
```

`"allow"` isn't a value Claude Code can read there, so bypass permissions mode stays blocked for every developer until you correct it.

Deny settings go the other way. One that isn't a list, such as `"deniedModels": 5`, denies nothing, so check that each deny setting holds a list.